Collecting the IDs of a session's resources into an array works in Ruby as long as one kind of entry is filtered out first. On a Claude Managed Agents session (beta), a memory store shows up in the resource listing without an `id`. The test that identifies it is `entry.type == :memory_store`, written with a Symbol, applied to each item of `client.beta.sessions.resources.list(session.id).data`.

```ruby
entries = client.beta.sessions.resources.list(session.id).data

ids = entries.reject { |entry| entry.type == :memory_store }.map(&:id)
```